**Q: I'm new to Anthropic's platform and keep seeing "Managed Agents" mentioned. What does it actually give me?**

Claude Managed Agents is a suite of composable APIs for building and deploying autonomous agents. It supplies four pieces that long-running agents need to reach production. The first is the agent harness, the component that calls Claude. The second is sandboxes, where the agent's code runs. The third is credential handling, and the fourth is session history, the log of what happened during a run. As Anthropic described it in November 2026, these APIs cover the infrastructure around the model so that long-running agents can get into production.